**Claude Platform on AWS and covered-model retention**

Claude Platform on AWS handles retention for covered models the same way as the direct Claude API. Covered models are Mythos-class models and similarly capable future models that Anthropic designates, and their prompts and outputs are retained for 30 days. An organization with zero data retention (ZDR) configures retention at the workspace level, and Anthropic handles the retained data under the same controls as on the direct API.